**We get Claude through Amazon Bedrock. Where would we manage the Microsoft 365 add-ins?**

You can manage them from the Enterprise Admin Console, in beta as of Anthropic's announcement on December 16, 2026. Anthropic said on that date that customers who run Claude through Amazon Bedrock could now use the console to manage the Claude add-ins for Microsoft 365, which are the add-ins for Excel, PowerPoint, Word and Outlook.

Bedrock is one of four setups that Anthropic named. The option also applies to customers who run Claude through Google Cloud Vertex AI, through Microsoft Foundry, or through their own gateway.